Three requests fired at once to set three groups' preferences on the same organization-owned plugin may not all succeed. The Claude Enterprise Plugins API works through simultaneous writes for a plugin one after another, and some can be turned away unapplied. Waiting for each response before sending the next write is the recommended pattern. A rejected write can be resent safely after a pause of a second or two, and it is recognizable as a `503` carrying `x-should-retry: true`.